**Q: Our config template sets effort to `xhigh` for every job, and the cheap classification job also switches thinking off. On Claude Haiku 5.5 that job now errors. Which setting do I change?**

Either one, because the pairing is what fails. Claude Haiku 5.5, Claude Sonnet 5.5, and Claude Opus 5 all answer a request that has thinking off and `output_config.effort` at `xhigh` or `max` with a 400 `invalid_request_error`.

To keep thinking off, bring effort down to `high` or lower:

```json
{
  "thinking": {"type": "disabled"},
  "output_config": {"effort": "high"}
}
```

To keep `xhigh`, use adaptive thinking by removing `thinking` or sending `{"type": "adaptive"}`. If you ever move the job to Claude Sonnet 5.5, note that it turns thinking off with `"between_tools"` in place of `"disabled"`, under the same `high` ceiling.